**Adding Agent Skills support: what the work covers**

Adding Agent Skills support to an AI agent or development tool means handling a skill's whole lifecycle. The agent discovers the skills, tells the model about them, loads their content into the model's context, and keeps that content effective over time. An implementer is expected to know the Agent Skills specification beforehand. The specification defines the `SKILL.md` file format, the frontmatter fields and the directory conventions that the integration builds on.